**`scroll` (Claude API computer toolset)**

The `scroll` tool, part of the computer toolset in the Claude API beta Messages reference, scrolls the screen at a specified (x, y) pixel coordinate. When `coordinate` is omitted, it scrolls at the current cursor position. Its input type is `BetaComputerScrollInput`, whose description carries a warning: "Do NOT use PageUp/PageDown to scroll." An input that scrolls down three wheel clicks at a given point looks like this:

```json
{
  "scroll_amount": 3,
  "scroll_direction": "down",
  "coordinate": [640, 400]
}
```